Disk usage on a device can grow after Claude Desktop moves to an Enterprise Admin Console organization, because each migrated session is stored twice. The app makes a copy for the organization as a background process and doesn't remove the original. This is the behavior of automatic import on Claude Desktop 5.11492.0 or later, when the **Automatically import earlier third-party sessions** switch is on.